# Questions and Answers: Slash Commands That Take a File Argument

These answers draw on the command-development skill in Anthropic's plugin-dev plugin, which covers Claude Code slash commands, the Markdown prompt files Claude executes when invoked.

**How can a command run the tests for one file?** The skill's Testing Pattern passes the first argument, `$1`, to an inline bash command and has Claude analyze the outcome and propose fixes for failures:

```markdown
---
description: Run tests for specific file
argument-hint: [test-file]
allowed-tools: Bash(npm:*)
---

Run tests: !`npm test $1`

Analyze results and suggest fixes for failures.
```

**How can a command document a file?** The Documentation Pattern declares `argument-hint: [source-file]` and writes `@$1`, which includes the contents of the file named by the argument. Claude is asked for function/class descriptions, parameter documentation, return value descriptions, usage examples, and edge cases and errors.

**What if the argument is not picked up?** The skill says to verify the `$1`, `$2` syntax, check that `argument-hint` (the frontmatter field documenting expected arguments) matches usage, and ensure no extra spaces are present.

**What if the command is missing altogether?** Check that the file is in the correct directory, that it has the `.md` extension and that its Markdown is valid, and restart Claude Code.

**How should the command explain itself to maintainers?** The skill recommends adding comments for complex logic, showing usage examples in comments, listing requirements and dependencies, and versioning commands by noting breaking changes. In its deploy example, an HTML comment (`<!-- ... -->`) follows the frontmatter and holds three lines: `Usage: /deploy [staging|production] [version]`, `Requires: AWS credentials configured` and `Example: /deploy staging v1.2.3`.